**What can be wrong with the machine itself when Claude Code refuses to start?**

*I'm writing a troubleshooting screen for a TypeScript Agent SDK desktop tool. Which startup codes point at the local environment?*

These values of `startup_failure_reason`, the result field (Agent SDK v0.3.274 or later) that says why Claude Code refused to start, describe the environment:

- `proxy_invalid`: A proxy setting isn't a complete URL.
- `temp_dir_unusable`: The per-user temporary directory is unsafe or couldn't be created.
- `cwd_unavailable`: The working directory was deleted, was moved, or can't be read.
- `cli_version_too_old`: This Claude Code version is below the minimum Anthropic requires.
- `shell_tool_missing`: On Windows, no shell tool is available, because Git Bash is missing and PowerShell is either missing or turned off with `CLAUDE_CODE_USE_POWERSHELL_TOOL`.

The result's `errors` array carries the failure message, which your screen can display.